Front-desk staff at a coworking space leave their conversation with the room-and-billing agent open for weeks. On Friday the developer changed the agent so that a manager approves each action, but the open conversations carried on as before.

Those conversations are sessions in Claude Managed Agents, in beta on Amazon Bedrock, and an update to an agent doesn't reach sessions that already exist. Setting the permission policy to `{"type": "always_ask"}` changed nothing for them.

Enforcing the approval means archiving each existing session of the agent and starting a new one in its place. The same applies to sessions of any coordinator, an agent that lists this one among its agents; update the coordinator to name the new version first, or its new sessions miss the change too. A replacement session also misses it if it names an older agent version or overrides the agent's tools.